A developer writing a Python assistant for a fishing charter has a function that looks up tide times. He is about to pass its answer back to Claude and wonders what form that answer has to take.

In the Messages API, a tool's answer goes back in a `tool_result` block, and that block's content is either a string or a list of content blocks. A handler function, meaning the Python function that does a tool's work, can therefore return a string that is used directly:

```python
result = {"type": "tool_result", "tool_use_id": call.id}
result["content"] = HANDLERS[call.name](**call.input)
```

`call` is the `tool_use` block in which Claude requested the tool, and `HANDLERS` is a dict from tool names to handler functions. His tide function should return text such as "High tide at 06:40". The handler call also needs a `try` block, so that a failure goes back with `is_error: true`.